When more than one Claude for Government routing rule could cover the same person, order settles it: rules run from the top down and the first match wins. A tenant administrator creates a rule by choosing who it applies to and the destination organization and selecting Add rule. Placing people by group depends on directory sync. These rules live under Sign-in routing on Identity and access.